A developer at an event-ticketing startup discovers that `signing-key.pem`, the private key that signs tokens for the company's agents, was committed to a public repository. The gradual handover used for routine key changes would keep the exposed key published.

A leak of the agent identity signing key on self-hosted Claude Managed Agents calls for immediate steps:

1. Publish a key set that holds only a new key.
2. Clear the cache of the web host that serves your public keys.
3. Restart every server with the new key.
4. Keep the leaked key out of the `published_key_files` setting.
5. Check that each server logs the new key's ID as `signing_key_id`.

The log check shows which key each server is using. The MCP servers and gateways that receive tokens still accept the leaked key until they get the new set, so their owners must act too.